**How should the set of tools in a Claude API agent evolve over the life of a project?**

Begin with bash, then add dedicated tools as specific needs appear. Bash comes first because it offers breadth: Claude can perform almost any action with it. Promote an action to its own tool, with typed arguments, when your harness (the code handling Claude's tool calls) needs one of four things:

- **Gating**, such as a `send_email` tool held for user confirmation.
- **Rendering**, such as a question shown as a modal.
- **Auditing** of that particular action.
- **Parallelizing**, such as read-only `glob` and `grep` tools marked parallel-safe.

Actions with none of these needs can stay in bash.